**A trip-planning agent that runs out of room**

A developer at a travel company has an agent that chats with customers for a long time while also calling search tools. Both the talk and the search results pile up, and long sessions get cut off at the context limit or become swamped.

Compaction in the Claude API fits this case. It is a general-purpose way to keep the context window lean: when input tokens cross a trigger, the `compact_20260112` edit replaces older conversation with a summary. It handles dialogue and tool results together, important content survives in summarized form, and the agent keeps working.

Two limits apply. Compaction does not give verbatim fidelity on specifics, so an exact detail may be dropped. It also does not persist anything across sessions. For a customer who returns in a new session, the developer needs memory, where the agent writes notes to persistent external storage.